A sample rate of 48000 Hz is the recommended fix when audio from a virtual microphone (custom audio fed into a meeting) glitches in the Zoom Meeting SDK for Windows. An incorrect sample rate is what produces the glitches, says the "Send Raw Data (Virtual Camera & Microphone)" guide, which ships with the Zoom plugin in the anthropics/knowledge-work-plugins repository.